**Q: I have five long explanations of uneven length for a lesson plan. In the `k12-lesson-plan-creation` skill's `lesson.json`, `cards` is the block for that, isn't it?**

No, use a `list`. In `lesson.json`, the content file behind every document in this skill from anthropics/k12-teacher-skills, `cards` is for 2–4 parallel items of roughly equal length, such as exit-ticket sort buckets or tier summaries. It is never for long or unbalanced items.

A `list` has two options to consider. Setting `ordered: true` makes a numbered sequence, which suits the problem set or procedure steps; anything else stays unordered. Giving the list a `label` makes it a titled enumeration, meaning several discrete items under one label.